**Create, read, update and delete endpoints in the fhir-developer skill**

The fhir-developer skill in Anthropic's Claude for Healthcare plugin lays out the RESTful endpoints of a FHIR API. Four of them handle single resources, with `[ResourceType]` standing for a type such as Patient and `[id]` for the resource's id. Create responds with 201 and a Location header, and delete responds with 204:

```
POST   /[ResourceType]              # Create (returns 201 + Location header)
GET    /[ResourceType]/[id]         # Read
PUT    /[ResourceType]/[id]         # Update
DELETE /[ResourceType]/[id]         # Delete (returns 204)
```